**Getting access to run agents on your own servers**

"Where is the sign-up button?" asked the CTO of a veterinary clinic software company, who had planned to run appointment-scheduling agents on servers that her team operates. The product she wanted is self-hosted Claude Managed Agents, and access to it is requested by contacting your Anthropic account team.

It also helps to check whether colleagues already went through that process. If you belong to a Claude Console organization that already has access, sign in to the Claude Console at https://platform.claude.com and switch to that organization. If none of your organizations has access, send the request to the Anthropic account team before planning work that depends on the self-hosted server, including its beta workload authorization grants feature.